**Troubleshooting: events missing from a Claude Managed Agents stream in Go**

*Symptom.* A Go program sends a user message to a Managed Agents session (a run of an agent), then opens the session's SSE (server-sent events) stream. Some of the session's events never show up in the loop.

*Cause.* The calls are in the wrong order. A session's event stream delivers only what occurs after the moment it opens. Anything that happened between the send and the open is not delivered on that stream.

*Fix.* Use the stream-first pattern: call `StreamEvents`, and only then call `Send`. Both methods live under the Go SDK's beta namespace, at `client.Beta.Sessions.Events`.

```go
stream := client.Beta.Sessions.Events.StreamEvents(ctx, session.ID, anthropic.BetaSessionEventStreamParams{})
defer stream.Close()

if _, err := client.Beta.Sessions.Events.Send(ctx, session.ID, anthropic.BetaSessionEventSendParams{
    Events: []anthropic.BetaManagedAgentsEventParamsUnion{{
        OfUserMessage: &anthropic.BetaManagedAgentsUserMessageEventParams{
            Content: []anthropic.BetaManagedAgentsUserMessageEventParamsContentUnion{{
                OfText: &anthropic.BetaManagedAgentsTextBlockParam{
                    Text: "Review the auth module",
                },
            }},
        },
    }},
}); err != nil {
    panic(err)
}
```

*If the send call does not compile,* compare its shape with the code above, level by level:

- The arguments are the context, `session.ID` and an `anthropic.BetaSessionEventSendParams` value.
- `Events` holds a slice of `anthropic.BetaManagedAgentsEventParamsUnion`, not a single event.
- A user message is chosen by setting `OfUserMessage` on the union.
- `Content` is also a slice, of `anthropic.BetaManagedAgentsUserMessageEventParamsContentUnion`, and text is supplied through `OfText` with a `BetaManagedAgentsTextBlockParam` whose `Text` field holds the string.

Doubled braces such as `{{ ... }}` in the code are a slice literal that contains one struct literal.